**Q: My logger matches `tool_use` blocks named "Task", and it has gone quiet since I upgraded. Yet "Task" is still in the init tool list. What happened?**

The subagent tool goes by two names in the Claude Agent SDK. It still appears as `"Task"` in the `system:init` tools list, but `tool_use` blocks now call it `"Agent"`. Before Claude Code v2.1.63, `tool_use` blocks also named it `"Task"`, which is why your old check worked.

To keep detection working across SDK versions, match both values in `block.name`. In Python:

```python
block.name in ("Task", "Agent")
```

In TypeScript:

```typescript
block.name === "Task" || block.name === "Agent"
```